A cycling-route assistant pulls in enormous forum threads, quotes one site that the team distrusts, and suggests trails on the wrong continent. Adding pleas to the prompt feels like the wrong tool.

Claude Managed Agents (beta) tunes its `web_search` and `web_fetch` tools through the toolset's `configs` entry. Five settings live there:

- `enabled` turns a tool on or off.
- `allowed_domains` and `blocked_domains` restrict which sites the tools can reach, which deals with the distrusted site.
- `user_location` localizes search, which addresses the faraway trails.
- `max_content_tokens` caps fetched content, which trims the forum threads.

One more layer can apply. When the session's environment uses `limited` networking, that environment's `allowed_hosts` also applies to both web tools, so check that list when a trail site cannot be reached.